**One repo lists the SDK as MIT and another as Apache. Which entry is the mistake?**

*Both use the `anthropic` Python package, at different versions.*

Both entries can be correct, because the license follows the version. Starting with the first releases that use API version `2026-10-21`, the Claude API SDKs and the `ant` CLI are licensed under the Apache License, Version 2.0. Releases before those remain under the MIT License.

For Python the dividing line is `anthropic` 2.0.0, so a repo on an earlier version is on MIT and a repo on 2.0.0 or later is on Apache 2.0. The CLI also switches at 2.0.0. The license change needs no code changes. If you keep records of dependency licenses, update each entry when that repo upgrades.